**Roles by group, with the server API key intact**

Perhaps your team is already organized into groups, and some clients still authenticate with the server API key. A self-hosted Claude Managed Agents server can serve both: it takes tokens from an OpenID Connect identity provider and maps groups to roles, while the key remains valid. That is the optional single sign-on feature, which only a self-hosted server has and the hosted service lacks.